Starting Claude Code with `--system-prompt`, `--system-prompt-file`, `--append-system-prompt-file`, `--setting-sources`, `--permission-prompt-tool`, or a `--tools` allowlist blocks a later renderer switch in that session. Switching with `/tui` restarts the process, and flags like these aren't handed to the new one. Claude Code therefore changes nothing and reports `Cannot switch renderers in this session`, giving the reason as `launch flags: a custom system prompt, a tool allowlist, or restricted settings`.